`temperature` cannot be set in a Claude API request to Claude Sonnet 5, and neither can `top_p` or `top_k`. Setting any one of the three returns a 400 error. The restriction is new for Sonnet-class models, so code migrated from an earlier Sonnet model may still contain these fields and needs them removed. Applications that used `temperature` for stylistic variety should guide tone and variety through system-prompt instructions instead.